**Backflush check, first test: against the routing**

The first test of the backflush check in the Claude for Manufacturing plugin's `data-consolidate` skill compares each operation actuals row with the routing, the file that lists a part's operations with setup time and run time per unit. Claude computes actual run hours ÷ quantity completed and sets it beside the routing's run standard. The two values are put in the same unit for this comparison only. When they fall within 1% of each other, the row is marked `probable_standard`.